**Q: My agent needs to talk to Docker from inside the Python Agent SDK sandbox. Can I just let the socket through? It's only a file path, so it seems harmless.**

You can allow it, but it isn't harmless. `SandboxNetworkConfig`, the `network` part of the sandbox settings, has two socket options. `allowUnixSockets` (`list[str]`, default `[]`) is macOS only and lists the Unix socket paths that sandboxed processes can access, such as the Docker socket. `allowAllUnixSockets` (`bool`, default `False`) allows every Unix socket and, on Linux, VM sockets (`AF_VSOCK`) as well.

A socket can lead to system services that reach outside the sandbox. Allowing `/var/run/docker.sock` effectively grants full host system access through the Docker API, which bypasses sandbox isolation. Allow only the sockets that are strictly necessary, and understand the security implications of each one.